The event handling pattern that the partner-built Zoom plugin gives for React Native Video SDK apps consists of three steps. Step one is to register listeners once, near the root of the app or session. Step two maps event payloads to typed state updates. Step three is to keep cleanup that removes the listeners on unmount or on leave. The pattern appears in an example file within Anthropic's knowledge-work-plugins GitHub repository.